`/create-viz`, `/build-dashboard` and `/validate` are slash commands in the Data Analyst plugin that Anthropic publishes in anthropics/knowledge-work-plugins. `/create-viz` creates publication-quality visualizations with Python. `/build-dashboard` builds interactive HTML dashboards with filters and charts. `/validate` performs QA on an analysis before it is shared, running methodology, accuracy and bias checks.